**Getting Claude Cowork to point out control gaps and weak spots in its draft**

*Beyond producing the SOX documents, can I make Claude tell me where the problems are? I mean problems in our process and also in its own draft.*

Two short instructions cover those needs in Claude Cowork. For the process, include "flag any step where a control looks missing" in your prompt. Control gaps then surface while you are documenting, when they are still easy to fix. For the draft itself, add "flag anything you're not confident about". That instruction shows you where to look first when you review the narrative, the risk and control matrix and the flowchart.